**Q: I'm staring at a blank page trying to decide who shouldn't be allowed into our study. What kinds of reasons does the NIH-FDA template suggest I think about?**

Section 5.2 of the NIH-FDA Phase 2/3 clinical trial protocol template, included in the clinical-trial-protocol skill in Anthropic's anthropics/healthcare repository, offers several criteria to consider for exclusion. They are pre-existing conditions or concurrent diagnoses, concomitant use of other medications or devices, and known allergies. It also names other factors that would cause harm or increased risk to the participant or to close contacts, or that would preclude the participant's full adherence with or completion of the study. The list is not exhaustive: the template says additional criteria should be included as appropriate for the study design and risk.